**Claude Tag one-to-one DMs**

One-to-one direct messages to Claude in Slack follow a different identity rule from channel requests in Claude Tag. When the member sending the DM has connected a Claude account, the conversation runs on that member's own claude.ai account. It does not run under the service accounts that Claude uses in channels. This rule applies only to members with a connected Claude account; DMs from members who have not connected one are a separate case.